An IT manager changes his agents' secret keys on a regular schedule and wants to report that the basics are covered. Anthropic's guide "Zero Trust for AI agents" says he should not. An organization running API keys with rotation policies should treat that as a known gap, and not as a legitimate posture for Foundation, the guide's minimum security tier. The reasoning is stated directly: "Rotating a credential that can be grepped out of a lockfile does not raise the cost to an AI-assisted attacker meaningfully." In other words, a key that a text search can find in a project file remains easy to find after it is swapped for a new one. The guide gives an order of work: move to short-lived tokens first, then bind credentials to hardware wherever possible.